**The `data` array of Get Cost By Dimension**

`data` holds the rows of one page returned by the Claude API's beta endpoint `GET /v1/organizations/analytics/cost`. Each row stands for one combination of the `group_by[]` dimensions that has usage or cost in the range, and for one time bucket when `time_bucket_width` is set. With neither parameter, `data` contains a single row. The `order_by` and `order` parameters decide the sequence. Rows split out by `cost_type` or `token_type` are kept next to each other and ranked as one unit.